A developer maintains an internal case-lookup service that his agency has connected to Claude. Colleagues want to use it from the Claude pane while drafting reports in Word, and he asks what his service has to allow for that to work.

In Claude for Government, the Claude for Microsoft 365 add-in (in early access) makes these calls from the user's machine. The pane on each device connects directly to every connector that applies to Claude for Microsoft 365; the **Connectors** card is where connectors are found.

His connector therefore needs two things. It must be reachable from users' networks. It must also accept cross-origin requests, which are requests from a page loaded from another host, coming from the agency's Claude for Government host, because that host is the add-in's origin. The same applies to each other connector that covers the add-in.